Priya, a network engineer, watches outbound traffic from the machines that run her company's Claude Code cloud sessions. A developer has just had Claude read a Slack thread and a Linear ticket, and Priya had assumed those calls started on her machines.

They didn't. Her company uses a Claude Code self-hosted environment (public beta on Team and Enterprise plans), where sessions execute on runners deployed inside its own network. Connector tools, meaning the claude.ai connectors such as GitHub, Slack, and Linear, are an exception. Anthropic calls them from its own infrastructure rather than from the runner. When Claude uses a connector in a self-hosted session, the traffic goes through `api.anthropic.com` instead of originating inside the network boundary.

Priya should draw connector calls on her network map as leaving through Anthropic. If tool traffic must stay inside, the workaround is running equivalent tools as local MCP servers on the runner image.